**Getting a transcript through after a survey share fails in Claude Code**

You agreed to share your session transcript from a survey prompt, and Claude Code answered `Couldn't share the transcript.` First notice whether the failure is isolated: when other requests are also failing, look at the network connection. To send the transcript by another route and explain what went on in the session, run `/feedback` at the Claude Code prompt, provided the command is available in your environment.